# Checklist: Before You Close or Delete a Personal Claude Account

Anthropic emails a data export when a personal Claude account closes, but that export has gaps. Complete these items while the account is still active.

- [ ] **Run your own data export first.** The one sent at closure may be missing some newer chats or their messages.
- [ ] **Save every artifact you want to keep.** Exports list artifacts as links, and those links can't be opened once the account is deleted or closed. The closure export holds no copies of artifacts, and any links it lists shouldn't be relied on.
- [ ] **Make each copy from the artifact itself.** Open the artifact, then export or download it if that option is available. An artifact link opens only for someone signed in with an active Claude account that has access, and only while the artifact is still available.
- [ ] **Check each copy for saved data.** A download or export of an artifact may not include the artifact's saved data.
- [ ] **Look in chats for older artifacts.** Legacy artifacts, meaning those made in a chat before September 16, 2026, are absent from the export's artifact list, as are deleted artifacts. A legacy artifact's text is usually in its chat.

**If the account has already closed:** you can't repeat the export. Should the emailed link be expired or fail to open, contact Support soon, because the export can't be sent again after the account's data is deleted. An owner of your organization may need to reach out on your behalf.